**Q: My new Agent Skill is installed, but Claude never seems to pick it up. Should I be rewriting the step-by-step instructions?**

Look at the description first. Anthropic advises testing a new Agent Skill on real tasks and refining the skill's description if it doesn't trigger. The description is the part of the SKILL.md file that says what the skill does and when to use it. Skills load on demand, and Anthropic lists their trade-off as "Depends on a well-written description to trigger." If you built a status report skill and it stays idle when you ask for a status report, revise the description, then run the same real task again to see whether the skill activates.